**Checking model support before shipping system events**

*We're choosing a model for a new agent, and I figured any model that runs Managed Agents also takes `system.message`. Safe assumption?*

No. Support for the `system.message` event, which adds system-level context to a session mid-conversation, varies by model in Claude Managed Agents (beta). Look up your candidate in the Managed Agents row of "Availability of mid-conversation system messages" in the Claude Platform docs before you design around the feature. If the agent's primary model isn't capable of mid-conversation system injection, the API turns the event away with a validation error named `model_does_not_support_mid_conversation_system`. Only the primary model matters for that check, because the API doesn't examine subagent models.